# Operations brief: running a shared Claude evaluation gateway on the OpenAI SDK

Several teams send test traffic to Claude through one internal service built on Anthropic's OpenAI SDK compatibility layer. The on-call engineer should know the following about limits and thinking.

**Limits.** Calls follow Anthropic's standard rate limits for the `/v1/messages` endpoint, even though the service speaks Chat Completions. Capacity planning starts from those limits.

**"I lowered `reasoning_effort` and nothing changed."** That is expected, because the layer ignores the field. Thinking is on by default for Claude 5 and later models and Claude Mythos Preview, with the `thinking` field omitted. Other models, such as Claude Sonnet 4.6, use `thinking` set to `{"type": "enabled", "budget_tokens": N}`.

**"What values can N take?"** It must be 1,024 or more, and smaller than whichever of `max_tokens` or `max_completion_tokens` the caller sets.

**"Changing N made no difference."** Check the model. Where the native Claude API rejects `enabled`, the layer turns it into adaptive thinking. On those models `budget_tokens` has to be present in the object but has no effect.

**"So can I ask for adaptive thinking directly?"** Sending `{"type": "adaptive"}` through the layer produces a 400 error.

**"The logs show answers but no reasoning."** The gateway is not dropping anything. Responses from the compatibility layer leave out Claude's thinking. A team that needs it should call the native Claude API, which can return summarized thinking.